**Q: Claude tells me "Couldn't reach the MCP server" for my connector, and a teammate got "Authorization failed." What should we check, and what do we send if we end up contacting support?**

Troubleshooting these two Claude connector errors includes DNS resolution checks and OAuth discovery diagnostics, so work through both. Pair them with server-side logging on your end and the MCP Inspector, a tool that verifies protocol compliance and exercises your auth flow. The "Troubleshoot your connector" guide has a structured walkthrough of both messages.

If you file a support request about the failure, include the `ofid_` reference ID. The same guide explains how to find it.